**Matching older accounts to enterprise identities in MCP**

Some accounts already exist when an organization configures Enterprise-Managed Authorization for the Model Context Protocol (MCP). To match them, the MCP Authorization Server falls back to the email claim of the Identity Assertion JWT Authorization Grant (ID-JAG), the token issued by the enterprise identity provider. That claim is not guaranteed to appear. Every ID-JAG does contain a subject claim, and this serves as the user's primary stable identifier. Preferring subject and falling back to email is how the server handles account linking.